**Q: My report from the Sentry triage quickstart says Seer was unavailable. That means my OAuth credential is broken, right?**

No. In the Sentry triage quickstart for Claude Managed Agents, an unavailable Seer is not an auth failure. Seer, which supplies root-cause analysis and remediation guidance in Sentry, can be missing for four reasons: the organization has not enabled it, the plan does not include it, repository/code mappings are absent, or the issue category is not supported.

The quickstart's agent tries Seer once per run. After that it labels the rest **Model hypothesis** instead of retrying. When Seer does return a result, it counts as evidence-backed advice, not as permission to run Autofix or open a pull request.